**How do I look up a single plugin marketplace through the Claude API if I already have its ID?**

Call the Get Plugin Marketplace endpoint: `GET /v1/organizations/plugin_marketplaces/{marketplace_id}`. Put the marketplace's ID in the path, and the API returns a `PluginMarketplace` object describing that one marketplace.

```
GET /v1/organizations/plugin_marketplaces/marketplace_01HxQ3v9KpZ2mTn8RwLc4Ys7
```

This endpoint belongs to the Plugins API, which only Claude Enterprise organizations can use. Claude Platform (Claude Console) organizations and organizations with HIPAA readiness enabled do not have access to it, so check which kind of organization your key belongs to before building on it.